Once burned by a setup charge that she noticed only after signing, Ingrid, who runs a landscaping firm, now wants warnings as much as she wants a price table. Claude can supply both. She uploads her vendor proposals and asks Claude to flag hidden fees, concerning contract terms and major feature gaps. Alongside the comparison spreadsheet, Claude can list red flags. In Claude Academy's payroll example, these were a 24-month contract with a 90-day cancellation notice, a $500 implementation fee buried on page 8, and a benefits admin feature requiring 5+ employees. Claude can also recommend which vendor suits which priority. In that example, working purely from the numbers, it matched one vendor to flexibility, another to growth past 30 employees, and the third to Slack integration.